Every Saturday a running club scans its A4 sign-up sheet at 130 DPI, and a Python script asks Claude where the ticked boxes are. The volunteer maintaining it skipped shrinking, since 1075×1520 is under 1,568 px on both sides, and the marks are off.

On a standard-tier Claude model that scan costs 39 × 55 = 2145 visual tokens (one per 28x28 patch), over the 1,568 budget, so it is resized to 924×1307. Doing that resize before upload keeps coordinates aligned with the sent image. With Anthropic's `resized_size` helper defined, Pillow needs one line:

```python
import math

def count_image_tokens(width, height):
    return math.ceil(width / 28) * math.ceil(height / 28)

def resized_size(width, height, max_edge=1568, max_tokens=1568):
    def fits(w, h):
        return (
            math.ceil(w / 28) * 28 <= max_edge
            and math.ceil(h / 28) * 28 <= max_edge
            and count_image_tokens(w, h) <= max_tokens
        )

    if fits(width, height):
        return (width, height)
    if height > width:
        resized_h, resized_w = resized_size(height, width, max_edge, max_tokens)
        return (resized_w, resized_h)

    aspect_ratio = width / height
    lo, hi = 1, width
    while lo + 1 < hi:
        mid = (lo + hi) // 2
        if fits(mid, max(round(mid / aspect_ratio), 1)):
            lo = mid
        else:
            hi = mid
    return (lo, max(round(lo / aspect_ratio), 1))

# image is a Pillow image: 1075x1520 becomes 924x1307
image = image.resize(resized_size(*image.size))
```

The defaults are standard-tier limits; high-resolution-tier models take `max_edge=2576, max_tokens=4784`.